Zero data retention (ZDR) for end customers, the customers who use Claude through your product or platform, has an ordered set of requirements within Claude API user profile setup. They apply when you offer ZDR in promptable offerings on certain Claude models. You begin by accepting terms that cover your end customers' traffic. Once the terms are accepted, you check which end customers are eligible, and you split your traffic into workspaces.